**Save with errors in the Claude Code managed settings editor**

**Save with errors** is the button in the managed settings editor on claude.ai that stores a Claude Code server-managed configuration while the editor displays `Errors detected in schema`. The editor checks JSON against a schema that can trail Claude Code releases, so a valid entry may get underlined. Use the button when the underlined JSON is a documented setting value or hook event and is not a duplicate key. Claude Code runs its own validation when it loads the settings. Editing this configuration requires the Owner or Primary Owner role on a Claude for Teams or Claude for Enterprise plan.